**Q: I've spotted the Google, HTML and batch tools in Botify MCP. What else is in there?**

A: Eight more tools complete the list of 24. Besides the tools whose names begin with `google_`, `html_` or `batch_`, the Claude marketplace listing for Botify MCP, the plugin that brings Botify's GEO and SEO data into Claude, names these:

- `action_board`
- `agentic_catalog_sources`
- `ai_gateway`
- `ai_visibility_campaigns_list`
- `botify_config`
- `calculator`
- `get_credit_usage`
- `knowledge`

Added to the seven Google-named tools, five HTML tools and four batch tools, these eight bring the total to 24. Each appears on the listing by name only, with no individual description.